Two requests land on an automation engineer's desk in the same week. Purchasing wants an assistant that works through a supplier's website, and accounting wants one that operates an old invoicing program that exists only as a desktop application.

The Anthropic TypeScript SDK has a separate beta toolset for each job, and both are used by subclassing an abstract class. For the supplier's website he uses the browser toolset and subclasses `BetaAbstractBrowserToolset20260801`, which drives a real browser. For the invoicing program he uses the computer toolset and subclasses `BetaAbstractComputerToolset20260801`, which drives a desktop.

Two limits apply to both. When either toolset throws a `ToolError`, the SDK's structured tool error, only the text blocks are sent to the model. The beta tool runner's `addTools()` and `removeTools()` methods also cannot add or remove runnable toolsets such as these.